A Data Protection Officer uses an internal tool on the Claude API to review an updated privacy policy. She can't tell which findings come from the policy's wording and which come from Claude's expectations of what such policies say.

A two-step, quote-grounded prompt ties the analysis to the text. Claude first extracts the most relevant exact quotes, with a stated fallback when none exist. It then analyzes using only those quotes, referring to each by number:

```text
As our Data Protection Officer, review this updated privacy policy for GDPR and CCPA compliance.
<policy>
{{POLICY}}
</policy>

1. Extract exact quotes from the policy that are most relevant to GDPR and CCPA compliance. If you can't find relevant quotes, state "No relevant quotes found."

2. Use the quotes to analyze the compliance of these policy sections, referencing the quotes by number. Only base your analysis on the extracted quotes.
```

This reduces hallucinations but doesn't eliminate them, so critical findings still need validation.